**What do I gain from adding all these verification steps to a Claude agent?**

*My teammate wants our agent to inspect results constantly. I'd like to understand the payoff before we write all those instructions.*

Your teammate is describing environment inspection, which lets Claude observe the results of its actions. Building it into an agent helps Claude catch errors early and ensures that the final output meets expectations. At the system level, you get an agent that is more reliable and self-correcting, and that handles unexpected results gracefully. In a video creation agent, for instance, screenshots extracted with FFmpeg let Claude confirm visual quality, and a check of file sizes and formats happens before any upload is attempted.